Large but fixed: when those words describe an agent's tool list on Claude Platform, the same definitions travel with request after request. Because they are stable, they can be cached once, and thousands of later requests can reuse the cached prefix at a reduced token cost. The right tool for this situation is prompt caching, applied to the tool definitions.